# Troubleshooting: a Claude for Government user is Unassigned and cannot use a model

**Symptom.** Someone in your Claude for Government organization appears as **Unassigned** and has no model access.

**What the status means.** An **Unassigned** user holds no seat on any seat tier, and model access depends on holding one. The status does not cover a new directory user who was held back by a full tier; that person isn't added to the organization yet.

**A cause to check: a full tier.** When a person joins, the tier mapped to one of their directory groups, or else the tier marked **New members start here**, may have had no room. In that case the person receives no seat, even when a different tier has seats to spare. To check current capacity, open the Seats page as an organization owner and compare two values for the tier in question. **Limit** is the number of seats allocated to the organization for that tier, and **Assigned** is how many users are on it, counting active users only.

**"We added seats, and the user is still Unassigned."** Extra seats go automatically only to **Unassigned** users who belong to a directory group mapped to a tier. Everyone else stays without a seat until someone picks a tier for them.

**Fix.**

- For a user in a mapped group whose tier is full, adding more seats seats them automatically.
- For a user outside any mapped group, an organization owner chooses a tier. A tenant administrator can also make the choice from the organization's admin view.